An operations manager asks Claude to collect her organization's wallet data in Tres Finance, confirms the summary, and the request comes back unsuccessful. She wants to know what went wrong and what her options are. The `tres-data-collection-commit` skill in the TRES Finance plugin for Claude Code covers this case. The run is a commit, started with the `triggerCommit` mutation, whose Boolean `status` field is `false` when the trigger itself failed.

When `status == false`, the skill tells Claude to treat the result as a failure and to show the returned `message` verbatim, so she reads Tres's own wording rather than a paraphrase. Claude then offers three next steps: re-run the commit, check the wallet configuration, or contact support if the error is opaque.